**Does privacy-legal's matter-workspace skill decide where drafts get saved, or when it's fine to look across matters?**

It decides neither. In the privacy-legal plugin of Anthropic's claude-for-legal repository, matter-workspace is a thin file-management layer for keeping client matters separate, and it does not auto-route outputs. The substantive skill, the one doing the legal work, decides where to write. Matter-workspace tells that skill which folder is active, not what to put in it.

It also makes no judgment on whether cross-matter access is appropriate. That access is governed by the `Cross-matter context` flag in the practice-level CLAUDE.md, the plugin's practice profile, and the skill reads the flag and obeys it.